`materiality`, `exposure_range` and `status` are the log fields that a settlement offer might change, whereas a procedural update, such as a hearing held or an order issued, usually affects just `stage` and `next_deadline`. That guidance helps Claude limit its prompts to relevant fields, and it appears in `matter-update`, a skill of the litigation-legal plugin in the GitHub repository anthropics/claude-for-legal.